For a virtual conference, an events company wants a sidebar that lists every small-group room by title and identifier. The front-end engineer building it tried `room.id` and is unsure which field actually holds the identifier.

In the Zoom Web SDK, the field is `boId`. The Breakout Rooms reference in the Zoom plugin, found in Anthropic's knowledge-work-plugins repository, shows that methods under `ZoomMtg.BreakoutRoom` take an options object with `success` and `error` callback functions. `getBreakoutRooms` delivers the breakout rooms (the meeting's smaller groups) in `response.result.rooms`, and each room has a `boId`, its room ID, and a `name`:

```javascript
ZoomMtg.BreakoutRoom.getBreakoutRooms({
  success: (response) => {
    const rooms = response.result.rooms;
    rooms.forEach(room => {
      console.log(`Room ID: ${room.boId}, Name: ${room.name}`);
    });
  },
  error: (error) => console.error('Error:', error)
});
```

The sidebar is filled from inside the `success` callback, and failures are handled in `error`.